**Wording results honestly: a style guide for cost-search reports**

A report on an eval-driven cost-reduction search for a Claude-powered app should claim only what the runs support. The pairs below use measured cases. A cell is one model at one effort level, and the incumbent is the configuration that candidates are compared with.

**A cleanup that missed its target**

- Overstated: "The cleaned prompt cost more."
- Supported: "Both cleanup cells missed their pre-registered 80% cost intervals entirely, landing above the ceilings, against a point prediction of a ~32% cut for the cleaned cell."

The first wording fails because both cells sat within the incumbent's own cost spread across identical-config runs.

**Closing the prompt lever**

- Evasive: "More prompt edits are planned."
- Supported: "The cleaned prompt did not come in under the named cost bar, so the prompt lever is exhausted here."

The second sentence is available only when that falsifier was registered before the cleanup round, and its purpose is to end the effort with a recorded finding.

**A rescued cheap cell**

- Overstated: "A prompt audit lifts low-effort cells from 0.64 to 0.98."
- Supported: "In one migration, the mid-tier model's low-effort cell rose from 0.64 to 0.98 after round-3 transcript-driven cleanup on the frozen model."

The lighter mechanical audit that precedes the model × effort search is untested for this purpose. Evidence that it recovers much of the gap is suggestive, not measured.

**The headline**

The joint confirm, the last run covering model, prompt and effort together, is reported against three adoption gates: quality band, cost margin and mechanism (the predicted cause appears in the measurements). The report should show that all three were registered before the run fired.